**I figured a bad grader would announce itself with some absurd score spike. We've seen none, so are we safe?**

No. The problem called mid-run grader drift looks like the opposite of a spike. When you hill-climb a Claude-powered app, the eval is checked for trustworthiness before the loop starts, yet it can still hold a rubric that is subtly wrong for one feature, or a canonical answer (the reference the grader treats as correct) that has gone stale. Neither produces an implausible jump in the score. The symptom is a single feature that refuses to move no matter what content you add for it. Watch for that stuck feature, and treat the grader as a suspect alongside the artifact you are tuning.